`errors.jsonl` is one of the outputs that a non-JavaScript eval runner must write to stand in for the Claude API skill's `runner-scaffold.mjs`. The others are `results.jsonl` rows, which carry per-case scores, and `traces/<id>_rep<k>.json` files, which carry per-case transcripts. Variant directories have to be named exactly `baseline` or `v<N>`, such as `v1` or `v2`. Field names follow the schema reference that the skill keeps in `shared/evals/report/`.